**The illustrative-model label on a drift table**

"vs. advisor-selected illustrative model [name] — not a client IPS" is a label marking figures measured against a model rather than a client's investment policy statement. It appears on the drift table, on everything derived from it, and again in the memo and Executive Summary. The label applies when no target was on file and the advisor picked from candidate families and risk profiles offered by a connected BlackRock Advisor Center, a choice Claude is barred from making. An advisor who declines, or has no connection, is asked for target bands instead. The rule comes from Claude for Financial Advisors' portfolio-rebalance-review skill.